Monday's sprint at a packaging supplier includes a report of which account managers have taken Anthropic's courses on Claude, and the developer is listing what to line up beforehand so that the work isn't blocked.

The report will use the Admin API's Claude Academy enrollments endpoint, which is for Claude Enterprise organizations without HIPAA readiness enabled. It has two prerequisites. The first is an Enterprise Admin API key with the `read:academy` scope; the organization's primary owner creates it in claude.ai, so the developer has to ask that person. The second applies only if the code goes through a client SDK or the `ant` CLI: it should be the latest version.

The key also needs a proper home. Whoever has it can read members' email addresses and course records, so it belongs in a secrets manager.